# Exercise: Valid, Invalid or Reserved? Classifying MCP `_meta` Keys

A key in the `_meta` metadata object of the Model Context Protocol (MCP, revision 2026-07-28) has an optional prefix and a name. A prefix MUST be dot-separated labels closed by a slash. Each label opens with a letter, closes with a letter or digit, and may hold letters, digits or hyphens inside. Classify each key before reading its answer.

**`com.example/run.id`** is valid and unreserved. The prefix follows the recommended reverse DNS notation, and the name may contain dots, hyphens and underscores in its interior.

**`example.com/run`** is well formed but discouraged, because implementations SHOULD write `com.example/` instead.

**`com.9lives/run`** is invalid, since a label MUST start with a letter.

**`com.example/_run`** is invalid. A non-empty name MUST begin and end with `[a-z0-9A-Z]`.

**`com.mcp.tools/run`** falls under a reserved prefix. Any prefix with `mcp` or `modelcontextprotocol` as its second label is kept for MCP, as with `dev.mcp/`, `io.modelcontextprotocol/` and `org.modelcontextprotocol.api/`.

**`com.example.mcp/run`** is unreserved, because `mcp` sits third and the second label is `example`.

**`progressToken`** is reserved by name and opts a request into progress notifications.

**`io.modelcontextprotocol/logLevel`** is reserved. The specification also reserves `protocolVersion`, `clientInfo`, `clientCapabilities`, `serverInfo` and `subscriptionId` under the same `io.modelcontextprotocol/` prefix.

**`baggage`** is reserved, as are `traceparent` and `tracestate`. These three carry OpenTelemetry trace context and are an exception to the prefix requirement, made to stay compatible with existing implementations and with OpenTelemetry's semantic conventions for MCP. Whenever they appear, `baggage` MUST use the W3C Baggage format and the other two MUST use the W3C Trace Context format.